**Format rules for `url` in `.claude/launch.json`**

`url` is the field in `.claude/launch.json` that gives the Claude Desktop Code tab an address to preview in place of `http://localhost:<port>`. Its value has two format requirements on top of the rules for localhost and external addresses. The scheme must be `http` or `https`, and the address must not contain a username or password. This value meets both:

```json
"url": "https://app.localhost:3000"
```